Where should the "is this allowed?" check live in a Go program whose Claude API tools run through the beta `BetaToolRunner`? The runner executes every tool Claude requests, so a check outside the tool cannot stop it. For a tool that sends email, the check has to come before the line that sends. That puts the approval gate inside the tool's own handler, in front of the work.